The ticket-triage skill in Anthropic's customer-support plugin lists, as a best practice, always checking for duplicates and known issues before routing a ticket to a team or queue. Its duplicate detection process has four checks: searching by symptom, searching by customer, searching by product area, and comparing the ticket against documented known issues. In the skill's workflow this check is step 3, and the routing decision is step 4.